**Beta headers for Skills requests**

`code-execution-2025-08-25`, `files-api-2025-04-14` and `skills-2025-10-02` are the three beta headers that the CLAUDE.md of the Skills cookbook in anthropics/claude-cookbooks lists as required for requests using Claude's Skills feature. The cookbook supplies them through the `betas` parameter of an individual call:

```python
response = client.beta.messages.create(
    betas=["code-execution-2025-08-25", "files-api-2025-04-14", "skills-2025-10-02"],
    ...
)
```

All three appear together in the same list.